# Code review: the compose file for a local MCP tunnel

This review covers the `docker-compose.yaml` used in the MCP tunnels quickstart for Claude Platform. MCP tunnels are in research preview and connect Claude to a private MCP server.

```yaml
services:
  mcp-proxy:
    image: us-docker.pkg.dev/anthropic-public-registry/images/mcp-proxy@sha256:d243d30642d39857a0579e465cb3b9bf3ae7c1141e83143bb6856777a31467a5
    volumes:
      - ./config/mcp-proxy.yaml:/etc/mcp-gateway/config.yaml:ro
      - ./data:/data:ro
    restart: unless-stopped

  cloudflared:
    image: cloudflare/cloudflared@sha256:0e56c13c7058fcef9c4f0e7d83372f82330548dbf8f8b366f3d8b506526d93b2
    command: tunnel --no-autoupdate run --url http://localhost:8080
    environment:
      - TUNNEL_TOKEN
    network_mode: "service:mcp-proxy"
    restart: unless-stopped

  hello-mcp:
    image: python:3.13-slim
    working_dir: /app
    volumes:
      - ./hello_server.py:/app/hello_server.py:ro
    command: sh -c "pip install --quiet mcp && python hello_server.py"
    restart: unless-stopped
```

**Service count.** Three services are expected: the two tunnel stack containers, `mcp-proxy` and `cloudflared`, plus the sample server `hello-mcp`. Each one carries the `unless-stopped` restart policy.

**Proxy.** The image comes from `us-docker.pkg.dev/anthropic-public-registry/images/mcp-proxy` and is fixed by a sha256 digest. Check the config mount closely, because the path differs on each side. The host file `config/mcp-proxy.yaml` appears in the container as `/etc/mcp-gateway/config.yaml`. The `data` directory, which holds the TLS certificate and key, appears as `/data`. Both mounts end in `:ro` and are read-only.

**cloudflared.** This image is digest-pinned too. No token value is written in the file, so `TUNNEL_TOKEN` has to be set in the shell that starts the stack. The `--url` argument targets `http://localhost:8080`, and `network_mode` names the `mcp-proxy` service.

**Sample server.** `hello-mcp` is a stock `python:3.13-slim` container working in `/app`. Its script is mounted read-only, and its command installs the `mcp` package with pip before running `hello_server.py`.